To line up flagged traffic with her own records, a developer at a plant-identification app hashes each stored request body and compares it with the copy she fetches from Anthropic. None of the hashes match, and one leaf photo has come back smaller than the original.

The mismatch is expected. Her copies come from the Safety Cases API, a beta part of the Compliance API that returns the flagged messages listed in a Safety Case, which Anthropic sends to an organization to investigate and answer. The `details.content` field holds the stored request and response, but Anthropic alters it in four ways. It removes thinking blocks, redacts MCP server tokens, and cuts some URLs to their host. It can also replace an image or a document with resized images or a placeholder.

A byte-for-byte comparison is therefore unreliable. She matches on `details.message_id` instead.